A Compliance API 500 that lacks the `x-should-retry: false` header is a transient failure. Retry it with exponential backoff: start at 1 second and double up to 60 seconds. Responses with status 502, 503, 504 and 529 are handled the same way, apart from a few specific 503s tied to local sessions, deletes and Security posture.